An engine answering a commit query in a math-proof siege run receives only two things: the query file, and after it the problem statement. A pointer to some earlier result would mean nothing to it, so the route it is asked to prove has to be written into the query in substance. The problem itself follows the query file, and the judge sub-agent leaves it out of every query. Both rules come from the SELECT BRIEF of the `/math-proof:siege` skill in the math-proof plugin for Claude Code.